`user_actor` and `unauthenticated_user_actor` sit on opposite sides of sign-in in the Claude Compliance API Activity Feed. The first `actor.type` value stands for a signed-in claude.ai or Claude Console user, or for a process Anthropic runs on that user's behalf, and has `email_address`, `user_id`, `ip_address` and `user_agent`. The second marks an action that took place before sign-in completed, such as `sso_login_initiated`, and has `unauthenticated_email_address`, `ip_address` and `user_agent`.